**Q: What does a Slack channel need before Claude Tag can review docs?**

It needs a "Knowledge and docs" connection, which links the channel to a tool where your documents live. Google Drive, Notion, and Confluence are examples. This connection is required for document review, because Claude Tag reads two things from these tools: the documents under review, and the checklist or policy they're checked against.

To see whether the channel has one, ask `@Claude what can you access from this channel?`. An admin can add the connection if it's missing. Keep in mind that Claude can reach only what the connected account can see in that tool.